The `--out FILE` option of `run_morning_digest.py`, the headless merchant digest script in Anthropic's commerce-agents repository, writes the whole result of a run to a file as JSON. That result covers the prompt, the text, the digest and the other components. The file comes in addition to what the script prints, which is the agent's reply and the `present_digest` payload.

```bash
python merchant-agent/managed-agents/scheduled-digest/run_morning_digest.py --out digest.json
```